# Checklist for owners: plugin sharing isn't working in Claude Team or Enterprise

Members of a Claude organization can share plugins (bundles of skills, connectors, and sub-agents) with each other when sharing is on. These are the reports an Owner or Primary Owner may receive.

**"I have no Share option."** Go to Organization settings > Plugins & skills and click the "Policy" tab. Plugins use the same toggles as skills, so confirm that Skill sharing is on, since it permits sharing between specific people. It starts on for Team plans and for Enterprise organizations that haven't changed it, and starts off for HIPAA-ready organizations. Ask where the plugin came from as well. Only plugins the member uploaded or created in Customize can be shared, and marketplace plugins cannot.

**"I can't pick a group."** Group sharing exists only on Enterprise plans and is off by default. Turn on Share with groups. If the organization uses custom roles, enable the Share skills with groups capability in the role too. The group must be one the organization has already set up.

**"A colleague shared a plugin, but it's gray."** That is the normal starting state. A shared plugin sits under Shared with you in the recipient's Plugins tab, grayed out until the recipient enables it. When shared with specific people, it lists the sharer as owner, and a link opens it for anyone it's shared with. Recipients get the sharer's current version.

**"The plugin is no longer shared with me."** The sharer can stop sharing at any time.

**"I want it in the organization library."** The Publishing setting on the same "Policy" tab lets users publish plugins there.